The API credits included with Claude Max, Ultra, and Team plans are valid only on the Claude Platform. There they cover four products: the Claude API, Claude Managed Agents, the Claude Agent SDK, and the playground in the Claude Console. Usage of these products is paid from the credits when it takes place in the Console organization linked to the plan.